**Q: Claude asked me a question in Claude Code, I started typing in the `Other` row, then changed my mind. I use vim mode and one `Esc` didn't dismiss the question. Bug?**

That's the expected behavior. When vim editor mode is on and you're entering your own answer in the `Other` row of a question from Claude, cancelling the question takes two presses of `Esc`. Hit it a second time and the question is cancelled.

If the double press bothers you, Claude Code lets you bind another key to cancel the question. With that binding in place, a single key press cancels it.